**Q: Mermaid Chart plugin for Claude: it's just a single render tool, right?**

No, it has seven. The Claude marketplace listing for Mermaid Chart, a plugin described there as validating Mermaid syntax and rendering diagrams as SVG, names these tools:

- `display_mermaid`
- `list_personal_diagrams`
- `save_diagram`
- `update_diagram`
- `repair_diagram`
- `sign_in`
- `get_diagram_by_url`

Going by the names, only `display_mermaid` refers to displaying a diagram. The other six names refer to listing personal diagrams, saving a diagram, updating one, repairing one, signing in, and getting a diagram by its URL. Anthropic notes on the same listing that it does not control which tools developers make available and cannot verify that they won't change.